Exclusions and Nit caps for Claude Code's Code Review go in `REVIEW.md` or in a file beside it at the repository root. An exclusion tells the review to skip paths, files or classes of issue, and a Nit cap limits how many nit comments it posts. Neither belongs in a skill that `REVIEW.md` includes, because Code Review doesn't accept a skill's text as the reason for either. Here the cap sits in `REVIEW.md` itself, above the skill line:

```markdown
# Review instructions

Report at most five Nits per review.

@.claude/skills/api-review/SKILL.md
```